**Brek - Hotel Wholesale Booking**

Brek - Hotel Wholesale Booking is a plugin listed in the Claude marketplace on claude.com. Its page there carries an "Add to Claude" option, and the listing sums up the plugin's job in one line: "Search and compare hotels with public and private wholesale rates." A person who adds it to Claude can use it to look for hotels and set the two kinds of rate side by side.